**Worst-case advisor output grows with the number of calls**

Two consults in a single request under a cap of 2048 can together produce up to 4096 tokens of advisor output, since each call receives the whole allowance. That per-call behavior belongs to `max_tokens` on the beta advisor tool in the Claude Messages API:

```json
{"type": "advisor_20260301", "name": "advisor", "model": "claude-opus-5-6", "max_tokens": 2048}
```

When choosing the number, 1024 is the floor. The upper limit is the output cap of the advisor model named in `model`, and going over it makes the API answer with a 400 error.